**Answer keys for a radiography quiz**

Samira develops a flashcard app for radiography students. She has a folder of CT slices and some general anatomy photos, and she wants Claude Opus 5.6 (`claude-opus-5-6`) to write the correct finding for each card and publish it automatically.

With vision in the Messages API, Claude Opus 5.6 can analyze general medical images, but it is not designed to interpret complex diagnostic scans such as CTs or MRIs. Its output should not be considered a substitute for professional medical advice or diagnosis, so the CT answers need to come from qualified instructors.

Automatic publishing is a problem for the other cards as well. Claude's image interpretations should always be carefully reviewed and verified, especially in high-stakes use cases, and tasks requiring perfect precision or sensitive image analysis need human oversight. Samira adds an instructor approval step before any card goes live.